**Confirming the right household before pulling data**

More than one household can match the same name, so a name match by itself is not enough to start gathering data for an estate brief. Anthropic's Claude for Financial Advisors plugin handles this with a rule directing Claude to confirm identity first and, when several households match, to list the candidates and ask the advisor to choose. The rule appears in the estate-and-tax-brief skill, whose single required input is the household name. When none is given, asking for it is Claude's first instructed step.